A small forecasting job at a ride-scheduling service for schools assumes that every file in the company's Claude-connected Amazon S3 bucket vanishes on a fixed date. Some files under `slab/` outlive the prediction, and a few never go.

Both outcomes are possible with Enterprise Frontier Safeguards (EFS, beta) customer-owned storage on Claude Platform. Anthropic deletes an object under `slab/` only after everything inside it has passed its retention period, so the object waits for its last contents to expire.

The permanent stragglers have another cause. Anthropic searches each day's objects for ones to delete, but it does so for a limited number of days. Whatever it hasn't deleted when that window closes remains in the bucket, and the setup files include no lifecycle rule that would remove it. Such leftovers should stay untouched while a workspace uses the bucket.